Extended thinking (`thinking.type: "enabled"`) comes with two limits on the Claude API. One concerns models: Claude Mythos Preview accepts the setting, as do Claude 4.6 and earlier models, and no others do. The other concerns request parameters: combining the setting with `max_tokens: 0`, the value used to pre-warm the prompt cache, yields `invalid_request_error`. A warm-up request therefore has no means of reproducing the thinking configuration of extended-thinking traffic.